**The host rule for Claude Tag's federated AWS roles**

A host must end in `.amazonaws.com` before an admin can list it on a federated AWS role connection in Claude Tag. Both `*.amazonaws.com`, a wildcard, and `s3.us-east-1.amazonaws.com`, a single regional host, satisfy that rule, while names under other domains don't. The setting where these hosts are entered, and where the suffix rule applies, is **Allowed AWS hosts**.